**Which actions bring conditional rules into context in Claude Code**

Reading a file, writing it, or editing it with Claude's Read, Write, or Edit tool can add instructions to a Claude Code session partway through. So can a Bash command that counts as a read, such as `head` or `cat` applied to one file. In each case the file has to match a glob pattern in a rule's `paths` frontmatter field. The instructions that arrive this way come from path-scoped rules, which are markdown files in `.claude/rules/` tied to particular files.